About 1 token per 2.8 characters is the conversion Anthropic uses to turn a 300,000-character sublease agreement into the 108,000 input tokens in its legal summarization cost estimate. The ratio was measured by running an example summarization prompt on a sample sublease agreement. That request consumed roughly 105,000 input tokens on Claude Opus 5.5, and about the same number on Claude Haiku 5.5.